**Q: I'd like to write a hookify rule by hand, and I learn best by looking at samples. Does the plugin keep any example files somewhere?**

It does. The hookify plugin, in Anthropic's claude-plugins-official repository, keeps example rule files in this directory:

```
${CLAUDE_PLUGIN_ROOT}/examples/
```

The `/hookify:list` command, which shows the hookify rules configured in a project, points users to that directory when it finds no rules at all. In that case the command also mentions creating a rule manually, with a file name such as `.claude/hookify.my-rule.local.md`. Rule files are markdown with YAML frontmatter, and they define a pattern to watch for along with a message to show when it matches.